An internal hostname served over plain `http` seemed good enough to an engineer at a dental-supplies wholesaler. Her team runs Claude Managed Agents on a self-hosted server, and she wanted its risk detection emails, which report sessions flagged as high risk, to carry a link that opens the console. She entered `http://agents.example.com` as the address, and the server log answered with this text:

```text
console.url is not an https URL
```

`console.url` is the right setting, since risk detection emails have no console link until it is set. The self-hosted Managed Agents server requires the `https` scheme for that value, so she changes it to `https://agents.example.com` and restarts the server. The value also has to stop at the scheme, host, and port, because a path triggers a separate error.